**Artifacts that change columns in a usage report**

A usage report built in late November 2026 could show artifacts under sessions that would earlier have appeared under chats, or the reverse. The same report could show more or fewer tool actions (`action_count`) and file edits (`file_edit_count`), which were now attributed to `sessions` while a session was running. It could also list skill or plugin use under `sessions` for a day on which no session started. All of these effects in `chat_cowork_unified_metrics` trace to the November 20, 2026 session rule in the Claude Enterprise Analytics API's List User Activity endpoint.